An engineer has just joined a platform team and been told she now owns the addresses to which her organization's event deliveries are sent. Before scripting anything, she wants to know which actions she can perform on them programmatically.

The Claude API's beta organization Webhooks API manages an organization's webhook endpoints, and every route sits under `/v1/organizations/webhooks`. It has six operations: create, list, get, update, delete and regenerate signing secret.

```
POST   /v1/organizations/webhooks
GET    /v1/organizations/webhooks
GET    /v1/organizations/webhooks/{webhook_endpoint_id}
POST   /v1/organizations/webhooks/{webhook_endpoint_id}
DELETE /v1/organizations/webhooks/{webhook_endpoint_id}
POST   /v1/organizations/webhooks/{webhook_endpoint_id}/regenerate_signing_secret
```

The lines appear in that same order. Create and list act on the collection path, while the other four operations target one endpoint through its `webhook_endpoint_id`. Her script therefore needs to cover these six calls, with the API's beta status in mind.